**My browser agent downloaded a CSV. Could I hand it to Claude as some kind of file block inside the click's result?**

Not as its own block type. In the browser use tool (`browser_toolset_20260801` on the Claude API), a result for a member call such as `left_click` accepts only `text`, `image` and `browser_state` content blocks. Anything else makes the request fail with `invalid_request_error` before Claude runs.

Downloads fit within those three types. The `browser_state` block, which reports open tabs and state changes, takes entries such as `download_completed` in its `state_changes` array. That entry can include a `path`, but only when another tool in the same environment, for example the bash tool or `file_upload`, can read the file there.